An operations analyst is building a monthly summary of defects and would like one simple column: repeat problem, yes or no. He asks whether the write-ups can be reduced to that.

The `ncr-writeup` skill in Anthropic's Claude for Manufacturing plugin defines three distinct recurrence outcomes and says they must not be collapsed. A CAPA here is a corrective and preventive action from an earlier problem.

- `first_occurrence` means the history was searched and nothing was found.
- `recurrence_prior_capa_held` means it happened before, the fix worked, and this is something new.
- `recurrence_prior_capa_failed` means it happened before and the fix did not hold.

A yes-or-no column would merge the last two, although the skill treats a recurrence after a closed CAPA as materially more serious than a first occurrence. The skill also keeps a separate value, `no_searchable_history`, for cases with no history to search.